When other analytics skills at Anthropic need guidance on how to execute a data warehouse query, they point to one file that serves as the single source of truth for querying the warehouse safely and effectively. That file is Anthropic's main warehouse skill, a set of instructions for Claude. Anthropic published its outline, with company details replaced by placeholders in square brackets, as the "Skill File Skeleton" in the appendix to its June 3, 2026 post "How Anthropic enables self-service data analytics with Claude."